A call that asks for the cursor's pixel position in the Claude Messages API appears as a block with `type: "tool_use"`, `name: "cursor_position"` and `toolset_name: "computer"`. Its `id` is a string matching `^[a-zA-Z0-9_-]+$`, which allows letters, digits, underscores and hyphens. Its `input` has the type `ComputerCursorPositionInput`. Whether the model made the call directly or a server tool made it on the model's behalf is recorded in `caller`, a `ToolUseCaller`. The type with these fields is `ComputerCursorPositionToolUseBlock`.